# Matching each test case to its validator

Before scoring the syntax of code generated by Claude, a Python evaluation has to pick the validator that matches the test case. The `format` value decides: `"json"` routes the output to `validate_json`, `"python"` routes it to `validate_python`, and everything else reaches `validate_regex`, because the regex branch has no condition of its own. These validators parse the output and score it. The function that does the routing in code-based grading is `grade_syntax`:

```python
def grade_syntax(output, test_case):
    if test_case["format"] == "json":
        return validate_json(output)
    if test_case["format"] == "python":
        return validate_python(output)
    return validate_regex(output)
```